Sellers of custom or personalized items on Etsy can have fields added to a listing for a photo upload, a choice list or a name to engrave. Clear instructions go with the fields, and an extra price is optional. The Create Listing for Etsy plugin in the Claude marketplace handles this through its add-personalization skill.